**Which Claude Tag settings stay editable by hand once read-only mode is enabled?**

Two categories stay open in claude.ai and Slack. The first is the reply mode (`reply_mode`), which read-only mode allows people to change. The second is any Claude Tag setting that the Claude Tag API doesn't manage. An organization owner can change those, and so can other people who are able to save that setting on a channel.

Narrower exceptions exist too: `instructions` or `model` changed in Slack on a group direct message, and `environment_id` changed to start or stop using a self-hosted runner pool. A manual `reply_mode` change can overwrite an earlier API value, because the later change wins. The API is in beta for Claude Enterprise organizations only.